A Claude apps gateway that won't start, Windows or Linux devices whose other Claude Desktop settings were turned off by a profile, and SSH sessions that still run with only a sandbox warning can all come from rolling out one key too early. That key is `sshHostSandboxUnavailable`, which older gateways and earlier Claude Desktop versions don't handle. Administrators avoid these results by updating devices to the versions in the configuration changelog, updating any gateway that delivers the configuration, and setting the key afterward.